A member unsure whether their employer has its own rules for using Claude on a Team or Enterprise plan has a specific person to ask. Organizations may maintain internal policies regarding their Claude for Work plan, and guidance on any such policies comes from the individual the organization designated to manage members' accounts and data, known as the Primary Owner.